**Why a Linked billing back end may need two JWTs**

A back end using Linked billing (beta) can end up needing two JWTs from its identity provider. The cause is a mismatch between two audiences. One is the **Expected audience** shown on the OAuth app's **Client authentication** tab in the Claude Console, which client assertions must carry. The other belongs to the federation rule that authenticates the operator service account for Claude API calls. The two are usually different when the federation rule's audience was left blank.